Mei manages all her command-line tools through global npm installs and wants Claude Code to stay among them. On npm 12, `claude` fails with `Error: claude native binary not installed.` because npm skipped the postinstall step that places the binary.

For a global install, she adds Claude Code to `allow-scripts` in her user npm config. If `npm --version` prints 12.0.x, she updates npm to 12.1 or later first. Setting `allow-scripts` replaces the whole value, so she reads the current list before saving:

```bash
npm config get allow-scripts
npm config set "allow-scripts=@anthropic-ai/claude-code" --location=user
npm install -g @anthropic-ai/claude-code@latest
```

Packages already listed go inside the quotes, as in `"allow-scripts=@anthropic-ai/claude-code,<package>"`. She should use the native installer instead if her `package.json` scripts call `npm install` under pnpm 9, pnpm 10, Yarn 1 or another tool that passes them this setting.